The service name `claude.googleapis.com` identifies Claude Models on Google Cloud (Anthropic managed) within Google Cloud. Access control runs through Google Cloud IAM, using permissions from this service. Each API route demands exactly one of those permissions: `GET /v1/skills`, for instance, demands `skills.list`. When the caller lacks the permission that a route needs, Google Cloud answers with an HTTP 403 error.